**Combining a skip list with an include list**

A museum's ticketing developer has a plan for staff screening: inspect just the visitor-services roles, and keep the existing exemption for curators on top.

Inference hooks, the Claude Enterprise feature that holds prompts and tool calls for a verdict from the organization's AI security server, don't combine the two. An organization uses excluded roles or selected roles, one at a time. He has to remove every excluded role, the curators' included, before changing **Inspect** to **Only selected roles**. From then on, roles are added or removed in the selector under **Inspect**.

When the museum is ready to inspect all staff, he turns **Limit by role** off. After he confirms, that action removes every excluded role and turns **Only selected roles** off, so it clears any exemptions along the way.